**Getting a computer ready for Claude**

Before Claude can operate a machine, three conditions must hold: the system runs macOS or Windows, the feature has been switched on in the desktop app's settings, and that app is awake and running. For handing off a task from a phone, Anthropic's launch instructions added a further step of pairing with the mobile app. These are the setup steps for computer use in Claude Cowork and Claude Code.